**Q: What kind of key do I need to read a project tag key from the Claude API?**

An organization-level Admin API key that carries the `read:project_tags` scope. That is the credential accepted by Get Project Tag Key (`GET /v1/organizations/apps/project_tag_keys/{project_tag_key_id}`), the endpoint that returns one tag key your organization defined in claude.ai. Check both parts: the key has to be an Admin API key at the organization level, and it has to have that scope.

With curl, the key goes in as a Bearer token:

```bash
-H "Authorization: Bearer $ANTHROPIC_API_KEY"
```

The request also needs `anthropic-beta: ce-project-tags-2026-10-09`, because the Admin API for project tags is in beta for eligible Claude Enterprise organizations.